Thirty-five operations under the tag Users, 21 under Groups, 8 under Contact Groups and 7 under Divisions add up to 71 endpoint operations. Those 4 tags cover 41 path templates, fewer than the operations because a path such as `/users/{userId}` accepts several methods. These figures describe the Zoom Users API, according to the coverage table and tag index in `users.md`, a reference file of the Zoom plugin for Claude in anthropics/knowledge-work-plugins.